Moving from an annual Claude Pro plan to a Claude Max plan can produce an account credit. If the remaining balance on the annual Pro plan is greater than the Max price, the subscriber receives a credit for the remaining balance, applied to future subscription costs. The Max purchase must use the same billing address as the previous subscription. A user whose billing address has changed must cancel Pro, wait for the subscription end date, and then sign up for Max with the new address. Google Play subscriptions instead convert unused value into extra days on the new plan.